**Q: What settings does the bio-research plugin use to train the single-cell model that DestVI builds on?**

That model is CondSCVI (conditional scVI), the required reference model for DestVI deconvolution in scvi-tools. The scvi-tools skill in Anthropic's bio-research plugin registers the single-cell reference `adata_sc` with `layer="counts"` and `labels_key="cell_type"`, creates the model with `n_latent=20`, and trains it with `max_epochs=200`:

```python
scvi.model.CondSCVI.setup_anndata(
    adata_sc,
    layer="counts",
    labels_key="cell_type"
)

sc_model = scvi.model.CondSCVI(
    adata_sc,
    n_latent=20
)

sc_model.train(max_epochs=200)
sc_model.history['elbo_train'].plot()
```

The last line plots the `elbo_train` entry of the model's training history. The trained `sc_model` is the object later passed to `scvi.model.DestVI.from_rna_model`, along with the spatial data.